`allowManagedMcpServersOnly` is a Claude Code setting that decides which MCP allowlists count. Without it, `allowedMcpServers` entries from every settings scope combine into one allowlist, so users can broaden the list in their own settings. When it is `true` in managed settings, allowlists outside managed settings are disregarded.

```json
{
  "allowManagedMcpServersOnly": true,
  "allowedMcpServers": [
    { "serverUrl": "https://api.githubcopilot.com/*" },
    { "serverUrl": "https://*.internal.example.com/*" }
  ]
}
```

The setting doesn't stop users from blocking servers with `deniedMcpServers` entries in their user settings.